A backend engineer relies on a few saved multi-step commands for his release routine in Claude Code. He is tired of the word `ultracode` launching a job whenever it slips into a prompt, but he hesitates to switch anything off in case his saved commands stop working too.

The `workflowKeywordTriggerEnabled` setting is narrow enough for him. It decides only whether typing `ultracode` in a prompt triggers a dynamic workflow, the kind of workflow Claude writes and staffs with agents. He can put this in `settings.json`:

```json
{
  "workflowKeywordTriggerEnabled": false
}
```

With the value `false`, the typed keyword no longer triggers a workflow. Three things are unaffected: the `ultracode` effort setting, the `/workflows` command and saved workflow commands. Turning dynamic workflows off for himself altogether is the job of a different key, `enableWorkflows`.